`interrupt()` is a method on the `Query` object that `query()` returns in the TypeScript Agent SDK (`@anthropic-ai/claude-agent-sdk`). It interrupts the query and works only in streaming input mode. What the promise resolves with depends on the Claude Code CLI underneath. If the CLI advertises the `interrupt_receipt_v1` capability in `SDKSystemMessage.capabilities`, the result is an `SDKControlInterruptResponse` that lists the messages pending at the moment the interrupt arrived. CLIs before v2.1.205 resolve `undefined` instead.

```typescript
interrupt(): Promise<SDKControlInterruptResponse | undefined>;
```